**Request template: what to ask your mail team before enabling email on self-hosted Claude Managed Agents**

Risk detection on a self-hosted Claude Managed Agents server sends its alerts through an SMTP server that you provide. The questions below collect the values in a form that the server accepts. Each is followed by the reason for asking.

1. **"What hostname or IP address does the SMTP server's certificate match?"** That answer becomes `mail.host`. Either kind of value is accepted, provided that the certificate matches it and no port is attached. On Docker Compose, ask for the full hostname.

2. **"Which port offers STARTTLS?"** The Managed Agents server connects in no other way. An answer of `465` is unusable, because setting `mail.port` to `465` stops the server from starting. Ask for a different port in that case.

3. **"Which address may the alerts come from?"** `mail.from` is required and has no default, so someone has to choose it. Request the plain address, such as `cma-server@example.com`. A form like `Agents <cma-server@example.com>` includes a display name, which the setting can't hold.

4. **"Does the SMTP server require sign-in, and with which account?"** If it does, the name goes in `mail.username` (`CMA_MAIL__USERNAME`) and its password in `mail.password`. Neither has a default. Get both before changing anything, since they are set together or not at all.

5. **"Can the password go to whoever manages the server's environment?"** `mail.password` is environment only and has no place in the settings file. The server reads it as `CMA_MAIL__PASSWORD`, which lives in `.env` on Docker Compose and in the `cma-server-keys` Secret on Kubernetes, or in the Secret named by `server.secretName` if that is set.